**A reachable MCP server that is waiting for credentials**

An MCP (Model Context Protocol) server can be reachable from Claude Code and still not be ready, because it needs proof of who you are. What it needs is a browser sign-in or a token passed with `--header`. This differs from a server that never responded, which Claude Code marks `✘ Failed to connect`. Running `claude mcp list` identifies the server that is waiting on credentials with the status `! Needs authentication`.